Every Monday, Kwame writes a progress summary for leadership and then scans the feature list for items nobody has touched in a long while. As the only operations person on his product team, he wants that repeating work to happen without him starting it by hand each week.

His team plans its features in Productboard. According to the Productboard connector listing in the Claude marketplace, pairing the connector with a scheduled agent lets Claude take on recurring product ops, meaning the repeating upkeep around product work. The listing gives two examples, creating status updates and flagging stale features, which are the two tasks on Kwame's Monday list.

The arrangement has two parts: the connector, which lets Claude work directly with Productboard data, and the scheduled agent it is paired with. A workspace admin needs to turn on MCP access in Productboard before any of this can be set up.